The "reasoning" panel in a ski resort's lift-status app sometimes stays empty at the start of a guest's second question. Its developer suspects a dropped field and considers inserting a placeholder into the saved conversation.

Nothing was dropped. With adaptive thinking on the Claude API, a response does not always contain a thinking block. In Anthropic's inventory example for `claude-opus-5-6`, whose output is illustrative, the follow-up turn opens with a bare `tool_use` call for MUG-9, and thinking appears only after the tool's result arrives.

No placeholder or extra branch is called for. A Python loop that dispatches on each block's type and appends `response.content` whole handles both kinds of response identically:

```python
for block in response.content:
    match block.type:
        case "thinking" if block.thinking:
            print(f"[thinking] {block.thinking}")
        case "tool_use":
            print(f"[tool_use] {block.input['id']}")
messages.append({"role": "assistant", "content": response.content})
```

The panel fills whenever a thinking block with text shows up.